When an on-call engineer is assigned to an outage, their usual spend cap on Claude Enterprise may leave too little room to work. The fix is a short-lived increase: grant more headroom as the incident opens, then undo it once the incident is closed. Let the incident management system decide who qualifies. One such check is that an incident ID is still live and lists that engineer as assigned. Both the increase and the rollback go through the Spend Limits API, which serves Claude Enterprise organizations only and needs an Enterprise Admin API key.